Two developers at a fitness studio's software vendor disagree over a whiteboard. Imani assumes that Zoom draws each participant's picture into their Windows app, and Joel assumes that they receive frames and draw them on their own. Both are describing something real.

The Zoom Video SDK for Windows provides two distinct video rendering paths, and each begins at an `IZoomVideoSDKUser`, the object for one participant. The first is the Canvas API, which is SDK-rendered and reached through `GetVideoCanvas()`. The second is the Raw Data Pipe, which is self-rendered and reached through `GetVideoPipe()`.

```cpp
user->GetVideoCanvas()->subscribeWithView(hwnd, aspect, resolution);  // SDK renders
user->GetVideoPipe()->subscribe(res, delegate);                       // you render
```

The Zoom plugin's singleton hierarchy guide in anthropics/knowledge-work-plugins documents both paths, so the choice for Imani and Joel is who should do the rendering: the SDK or their own code.